**Role profile: `anthropic-efs-${RoleDigest}-maintenance`**

Of the seven IAM roles in the Enterprise Frontier Safeguards (EFS) CloudFormation template for a customer-held Amazon S3 bucket, this is the one for Anthropic's maintenance work.

**Accepted purposes.** A source identity names why a role is assumed, and this role accepts four:

```yaml
sts:SourceIdentity: [anthropic-efs-maint-manifest, anthropic-efs-maint-rewrite, anthropic-efs-maint-reclaim, anthropic-efs-maint-backstop]
```

**Objects.** In `slab/`, `media/` and `slab-manifest/`, at the top of the bucket or under `safeguards-data/`, it may use `s3:GetObject`, `s3:GetObjectVersion`, `s3:PutObject`, `s3:DeleteObject`, `s3:AbortMultipartUpload` and `s3:ListMultipartUploadParts`. A delete by this role is a soft delete and leaves every object version in place.

**Inventory.** The role lists `inventory/` and `safeguards-data/inventory/` and gets the reports there. S3 (`s3.amazonaws.com`) is the writer of those reports, under three conditions in the bucket policy: the bucket's account as `aws:SourceAccount`, the bucket as `aws:SourceArn`, and `bucket-owner-full-control` as `s3:x-amz-acl`.

**Settings.** `ReadBucketConfiguration` gives read-only sight of the bucket policy and of the configurations for location, versioning, lifecycle, encryption, public access block, ownership controls, Object Lock, request payment, replication, metrics and inventory. Example actions are `s3:GetLifecycleConfiguration` and `s3:GetBucketPolicy`.

**Encryption.** The role holds `kms:GenerateDataKey` and `kms:Decrypt` on `RetentionKey`, the bucket's KMS key, valid only when `kms:ViaService` equals `s3.${AWS::Region}.${AWS::URLSuffix}`. The ingest role has the same two actions, and the read role has `kms:Decrypt` alone, under the same key and S3 limits.